**Q: This feels backwards to me. Wouldn't letting agents compile their translations give better code? Why does the Claude Code Migration Kit forbid it?**

The Claude Code Migration Kit gives two reasons for banning the compiler inside the translation loop. The cheap reason is load: an expensive build run independently by 64 agents "turns the machine into a space heater." The important reason concerns incentives. Step 3's contract is "drafts don't need to compile," and the kit holds that an agent able to compile starts optimizing for the compiler instead of the rulebook (RULEBOOK.md), playing it safe and translating less. The compiler is deferred to Step 4. If the target's typecheck is cheap, such as `tsc` or `go vet`, the kit advises running it inside the loop instead.